**When a browser action leaves nothing to report**

A click can succeed without changing tabs or starting a download. For that result, send no placeholder value, and leave the state information out:

```json
{
  "type": "tool_result",
  "tool_use_id": "toolu_01EgTXj1FjE2FCTt2zNFWLao",
  "toolset_name": "browser",
  "content": [{ "type": "text", "text": "Clicked element ref_5." }]
}
```

The Claude API answers an empty event array with `invalid_request_error`. In the browser use tool (`browser_toolset_20260801`), silence means dropping the `browser_state` block or dropping its `state_changes` field.